No settings change is normally required to adopt a brand-new model when a self-hosted Claude Managed Agents server calls the Claude API or Amazon Bedrock. The server discovers the model by reading the list of models that the provider publishes, even though the model postdates the server's release. Google Cloud, Microsoft Foundry and gateway setups need a manual mapping instead. The two `inference.provider` values that get this automatic discovery are `anthropic` and `bedrock`.